**How to set up dynamic workflows in Claude Managed Agents**

A dynamic workflow lets one agent in Claude Managed Agents run many other agents in phases, as a background job called a workflow run. These steps take an agent from plain configuration to one that can start such runs.

1. **Check availability.** Every team has dynamic workflows on. What remains is configuring the agent.

2. **Add the setting to the agent.** The `multiagent` field on the agent carries it:

```
multiagent: {
  type: "multiagent_20261001",
  workflows: {type: "enabled"}
}
```

For an agent that already exists, update it with `POST /v1/agents/{id}` and do not create a new one. An update that changes the agent produces a new version, and sessions already running keep the version they pinned. If the agent is managed with `ant apply`, edit its file and re-run that command.

3. **Write the system-prompt line.** Setup has a second half beside the `workflows` setting: a line in the agent's system prompt saying when to start a run. An agent that reviews product manuals might be told, for example, to start a workflow run when it is asked to process a large batch of them.

4. **Keep the roster if there is one.** An agent that already coordinates a roster of agents does not need to give it up, because `workflows: {type: "enabled"}` works in combination with a roster.

5. **Watch for the run's events.** Workflow runs have an event family of their own, named `workflow_run.*`, so code that handles events should expect names with that prefix.